**Which tools does the Windmill HR connector list for employees and workspace members?**

The Windmill HR connector for Claude lists four tools with the `employees_` prefix and three with the `members_` prefix:

```
employees_count
employees_groups_load
employees_query
employees_update
members_count
members_invite
members_query
```

These line up with the connector's people data feature, which lets users query and update employees, manage groups and invite workspace members. Both families have a count tool and a query tool. Among these seven, updating appears on the employee side (`employees_update`) and inviting on the member side (`members_invite`).